Pushing to the company registry worked from a laptop that was already signed in. The developer at a marina operator now wonders how the servers behind the berth-reservation link to Claude will fetch those rebuilt containers, and he hasn't drafted any deployment files.

For an MCP tunnel in Claude Enterprise with images built to trust a forward proxy's certificate authority, his task today is small. Because the install's own files aren't written yet, he just records each built image's repository and digest.

Once the files exist, registry access depends on the deployment method:

- **Helm:** list a pull Secret under `imagePullSecrets`, and create that Secret before deploying. On rendering the chart, check that the images have the digests of his builds.
- **Docker Compose:** sign in to the registry on each host.